A user's state in a Zoom Video SDK for Web session is spread across a handful of fields. Video being on is `bVideoOn`, muted audio is `muted`, screen sharing is `sharerOn`, audio sharing is `bShareAudioOn`, and host status is `isHost`, all of them booleans. The audio type is held in `audio` as an empty string, `'computer'` or `'phone'`. Identity comes from a numeric `userId` and a `displayName`. These eight fields make up the `Participant` interface.

```typescript
const me: Participant = client.getCurrentUserInfo();
me.bVideoOn;  // boolean
me.sharerOn;  // boolean
me.audio;     // '' | 'computer' | 'phone'
```